Dropping `anthropic-beta: skills-2025-10-02` is step one of migrating an integration off the beta of the Claude API's Skills API, which manages Agent Skills and no longer needs a beta header. Direct HTTP clients delete this line from their requests:

```http
anthropic-beta: skills-2025-10-02
```

SDK users call `client.skills` in place of `client.beta.skills`. Remaining on `client.beta.skills` works only with SDK releases that have stopped sending the header, for example TypeScript SDK 0.122.0 and later. Earlier releases attach it from that namespace even when the caller passes no beta names. Migrating is optional, and requests with the header keep working.